A backend lead has tucked an AGPL-licensed component into its own small service, reachable only through an API, and believes the separation keeps its license from applying. The `oss-review` skill in the ip-legal plugin of Anthropic's claude-for-legal repository takes a different view. For most licenses, it says, a network API call does not trigger copyleft, the obligation to disclose source. AGPL is the exception: its network-interaction clause means that serving the software over a network is distribution, so an AGPL component behind an API in a microservices architecture still triggers. The skill also treats the meaning of AGPL's "interacts over a network" as a contested question to flag for attorney review.

Her MPL-licensed parser is a separate case. MPL has file-scope copyleft: only the modified files carry it, not the whole work. The check is whether any copyleft files were modified.